**Q: Claude Opus 4.5 is doing tricky multi-file debugging for us with `budget_tokens` at 1,024. Is that too stingy, and where should I move it?**

That value is the minimum, and it's the suggested starting area for short tasks. For complex work such as multi-file debugging, begin at 16,000 or more, keep the budget below `max_tokens`, and adjust from the results you get.

Raise it in steps. In extended thinking, the deprecated Messages API mode that `budget_tokens` controls, a larger budget allows more reasoning, but the returns diminish and latency grows. After each change, compare answer quality and read `usage.output_tokens_details.thinking_tokens` to see how much Claude Opus 4.5 used. If you go past 32,000 tokens, send the requests through batch processing to avoid timeouts.